**Claude's own account in a team connection**

A team connection in Claude Tag links a channel to one of the team's tools, and Claude works in that tool through an account of its own. Your admin sets up that account. Claude can do only what the account allows, and every action it takes in the tool appears under Claude's account rather than under the name of the person who made the request.